Priyanka's travel-booking agent drives a web browser, operates a desktop and also calls her own fare-lookup tool. She is writing the dispatcher that routes each tool call from the model, and she needs to know how many broad kinds of call to branch on.

In the Claude beta Messages API, `BetaToolsetToolUseBlock` answers with three. It is a union of `BetaBrowserToolUseBlock`, `BetaComputerToolUseBlock` and the general `BetaToolUseBlock`. The first two are unions themselves, with one block type per action, such as `BetaBrowserNavigateToolUseBlock` or `BetaComputerKeyToolUseBlock`. The third is a plain object whose `input` is an open map. A toolset is a family of related tools, and member blocks name their family: the browser's `close_tab` block has `toolset_name: "browser"`, and the computer's `key` block has `toolset_name: "computer"`. Priyanka's dispatcher gets one branch for each of the three.